**Our Access Transparency parser uses an exhaustive switch on `reason_code`. Which values relate to investigations, and could a surprise value break the switch?**

Access Transparency, which records Anthropic personnel's access to your content on the Compliance API Activity Feed, draws `reason_code` from a closed set. Anthropic says it will update its Access Transparency page if it ever introduces a new code.

Two values concern safety or policy investigations. `safety_review` means the content was viewed as part of a usage-policy or safety investigation. `policy_violation_investigation` means the content was preserved during a Trust and Safety policy-violation investigation. The first describes a view and the second describes a preservation, so give them separate branches. Your switch also needs cases for the other two codes, `incident_response` and `csae_report`.